**Correcting a draft: five claims about Managed Agents permission policies**

A teammate drafted a one-page summary of permission policies in Claude Managed Agents, the settings that control which agent toolset, MCP and custom tool calls can run. Five lines needed edits.

> "Generally available on the Claude API."

The status is beta on the Claude API, and equally on Claude Platform on AWS, Claude Models on Google Cloud (Anthropic managed) and Amazon Bedrock. All four cover all Managed Agents models.

> "Behaves identically everywhere."

Amazon Bedrock has its own defaults. There, an agent toolset or MCP toolset submitted without a policy receives `auto` (the server allows, denies or asks), falling back to `always_ask` (every call waits for approval) where `auto` isn't available.

> "No special header."

The beta header `managed-agents-2026-04-01` is required. Beta headers are how callers reach experimental features and new model capabilities that are not yet part of the standard API.

> "Transcripts are discarded when the session ends."

They persist until you delete them, since sessions are stateful resources. Managed Agents is not eligible for zero data retention (ZDR), apart from self-hosted Managed Agents under Legacy ZDR.

> "HIPAA eligibility varies by sub-feature."

It does not vary. Managed Agents is not eligible for HIPAA, and the same holds for every sub-feature, including permission policies.

The reviewer also asked for the scope of the last two points to be written out. They apply to these endpoints:

- `/v1/agents`
- `/v1/sessions`
- `/v1/environments`